# How to list Managed Agents sessions on Amazon Bedrock with curl

List Sessions is the beta Managed Agents endpoint on Amazon Bedrock that returns a list of sessions, where each session was created from a specific agent and agent version. Calling it from a shell takes four steps.

**1. Build the URL.** Send a GET request to `https://bedrock.$AWS_REGION.amazonaws.com/anthropic/v1/sessions`. The variable `$AWS_REGION` is the AWS region that forms part of the Bedrock hostname.

**2. Add the Anthropic headers.** The Claude API reference example sends `anthropic-version: 2026-10-21` and `anthropic-beta: managed-agents-2026-04-01`.

**3. Sign the request.** Authentication in this example is AWS Signature Version 4 (SigV4). Give curl the option `--aws-sigv4 "aws:amz:$AWS_REGION:bedrock"`, whose last segment, `bedrock`, is the signing service name. Supply the key pair through `--user`, with the access key ID before the colon and the secret access key after it.

**4. Attach the session token.** The AWS session token travels in its own header, `x-amz-security-token`, next to the key pair.

Put together, the call reads:

```bash
curl https://bedrock.$AWS_REGION.amazonaws.com/anthropic/v1/sessions \
    -H 'anthropic-version: 2026-10-21' \
    -H 'anthropic-beta: managed-agents-2026-04-01' \
    --aws-sigv4 "aws:amz:$AWS_REGION:bedrock" \
    --user "$AWS_ACCESS_KEY_ID:$AWS_SECRET_ACCESS_KEY" \
    -H "x-amz-security-token: $AWS_SESSION_TOKEN"
```

Four environment variables need values before the command runs: `AWS_REGION`, `AWS_ACCESS_KEY_ID`, `AWS_SECRET_ACCESS_KEY` and `AWS_SESSION_TOKEN`. The region appears twice, once in the hostname and once in the signing string. With no query parameters, the endpoint returns up to 100 sessions per page, newest first, and leaves out archived sessions.